**Does it matter to the ip-legal cease-desist skill whether the person infringing is a stranger or someone we do business with?**

Yes. Step 3 of send mode in the cease-desist skill, from the ip-legal plugin in Anthropic's claude-for-legal repository, identifies your relationship with the recipient, because it changes the tone, the approver, and whether to draft at all without escalation. Competitors (direct or adjacent) and strangers get the standard posture. With a reseller or channel partner, the tone adjusts and the soft-letter path is considered. For a former licensee, ex-employee or former partner, contract provisions likely apply and should be cited. A current customer or partner triggers automatic escalation under the practice profile, flagged before drafting.